**Should the compaction summary go in a user message or the system prompt when I continue the chat?**

Neither. In the Python SDK, the block returned by Claude API compaction (beta, header `compact-2026-09-04`) goes back as an assistant message at the front of `messages`. The kept turn, which you left out of the compaction request, comes next, and a new `user` message comes last. Below, `summary` is the compaction response for `history[:2]`:

```python
history = [
    {"role": "assistant", "content": summary.content},
    *history[2:],
    {"role": "user", "content": "Which day should the release go out?"},
]
```

For the kept thinking to stay valid on a model with preserved thinking, such as Claude Fable 5.1, send the kept messages exactly as stored, don't resend the summarized ones, and leave `system` and `tools` unchanged.